Priyanka has taken over a set of agent deployments from a colleague who moved to another team. Before she changes anything, she wants to know what each agent gets handed when one of its sessions starts.

The Anthropic Terraform provider, which manages Claude Managed Agents resources as code, has a data source named `anthropic_beta_deployments` that lists deployments. Every deployment in its `items` list carries a read-only `resources` list describing what is attached to sessions created from that deployment. An entry in `items.resources` has one of three nested attribute types: `file`, `github_repository` or `memory_store`. The list echoes the input minus write-only credentials.

```hcl
data "anthropic_beta_deployments" "all" {}

output "attached" {
  value = [for d in data.anthropic_beta_deployments.all.items : d.resources]
}
```

Priyanka reads the output and sorts each entry into an uploaded file, a GitHub repository or a memory store.